`left_click` belongs to the browser toolset in the Claude beta Messages API, and its input type is `BetaBrowserLeftClickInput`. The action performs a left-click, and it can be aimed in either of two ways. One is a viewport coordinate, a pixel position in the browser viewport. The other is an element reference, an identifier such as `"ref_7"` returned by a prior `read_page` or `find` result.